# Design note: where task and memory data goes in a Claude Enterprise migration

When Claude Desktop migrates from a cloud provider (Claude third-party) to Claude Enterprise, scheduled tasks and memory follow different paths. This note traces three of them.

**Path 1: a scheduled task that Claude Desktop moves to the Claude Enterprise cloud.** What travels is the task's definition, meaning settings such as name, prompt, model and schedule, together with the paths of the folders and files it uses. The files are not uploaded by the move, and the computer keeps a paused copy of the task. Later runs act on files in the task's folders with no approval step for reading, changing or running commands, regardless of the permission mode set on the task. Only deletion waits for a person to approve.

**Path 2: memory migration.** This part runs where Anthropic has turned it on for the organization and the `importThirdPartyHistoryIntoOrgUUID` key is deployed on the computer. Claude duplicates, word for word, the memory notes that it kept for the user in Claude (third-party) and the project memory of migrated projects. The user neither selects nor reviews the notes. The destination is Claude Enterprise on the same computer, where the notes become the user's memory on that computer and each migrated project's memory. A local destination does not mean the content stays local, because tasks in Claude Enterprise can read the notes, and their content can reach Anthropic with those tasks.

**Path 3: Add to memory.** The **Add to memory** action in **Settings > Privacy > Import** is a separate mechanism. It saves notes to the user's Claude account, rewritten in Claude's own words, whereas Path 2 places an exact copy on the computer.